# How to point `ant` at a self-hosted Claude Managed Agents server and create an agent

This procedure assumes that the self-hosted Claude Managed Agents Docker Compose stack, a development setup made of the server, PostgreSQL and sandbox workers, is already running on your machine.

**1. Open a second terminal.** Use the directory that holds `.env`, and reserve this terminal for the `ant` CLI. Leave every `docker compose` command in the first terminal.

**2. Set two variables.**

```bash
export ANTHROPIC_BASE_URL=http://127.0.0.1:8400
export ANTHROPIC_API_KEY=$(grep '^CMA_SERVER__API_KEY=' .env | cut -d= -f2)
```

Despite its name, `ANTHROPIC_API_KEY` here takes the server API key, stored in `.env` as `CMA_SERVER__API_KEY`. Your Claude API key is the wrong value for this terminal. These variables are also the reason for keeping two terminals: `docker compose up` run from here would hand them to the server, and the server would send its calls to itself rather than to the Claude API.

**3. Save the agent definition** as `quickstart-agent.md`. The settings go in YAML front matter, and the body text follows it.

```markdown
---
name: Quickstart agent
model: claude-opus-5-6
tools:
  - type: agent_toolset_20260401
---

You are a helpful assistant.
```

An agent made from this file has the built-in tools and may run them without asking you first.

**4. Apply the file.**

```bash
ant apply --yes quickstart-agent.md
```

Before it creates the agent, the command warns that it `could not determine the organization and workspace` and shows a `404` error. On your own server this output is normal, and the agent is still created.